Kenji maintains an open-source Dart library for parsing dates. A contributor has asked how much of the library the tests actually exercise, and Kenji would like a report to share instead of a guess.

The measurement he wants is called coverage, and the Dart and Flutter plugin for Claude has a skill for it named dart-collect-coverage. The skill does two things: it collects coverage using the coverage package, and it creates an LCOV report. That LCOV report is the output Kenji can pass to his contributor. Dart and Flutter is the official Claude plugin for these technologies and installs dart-collect-coverage along with other Flutter/Dart Skills. One of those, dart-add-unit-test, writes unit tests using `package:test`, so the same plugin handles both writing tests and measuring their coverage.